**Retrying a refusal when you want control over the second attempt**

Where should a second attempt run after Claude Sonnet 5.6 refuses a request? It can run in your client, through retry logic of your own or through the SDK middleware. It can instead run on the server, using the beta server-side fallback feature where the platform supports it. If you plan to redeem a fallback credit on your own retry, or to list fallback models yourself, only two models qualify: `claude-sonnet-5` and `claude-sonnet-5-5`.